**Platforms with no Managed Agents entry for OpenTelemetry**

*Reverse question: where is agent session tracing for Claude not listed? I want to cross those off before a planning meeting.*

Cross off four: Amazon Bedrock, Amazon Bedrock (bedrock-runtime), Claude Models on Google Cloud (Google managed), and Microsoft Foundry. For each of these, OpenTelemetry support names the Messages API as "Available" on all models and has no entry for Managed Agents. They remain valid choices if the traffic you want to trace is Messages API requests. If tracing Managed Agents sessions is a requirement, three candidates are left after the cut: the Claude API, Claude Platform on AWS, and Claude Models on Google Cloud (Anthropic managed), all of which list both APIs.